BioMedCore is the literature collection among the six data collections, called Cores, in the Amass Connector for Claude. According to the connector's Claude marketplace listing, it holds 43M+ records. These come in two kinds: peer-reviewed publications drawn from PubMed/PMC, and conference abstracts from society meetings.